**Before swapping the policy on a key in use**

Anthropic has to remain able to decrypt whatever your AWS KMS customer-managed encryption key (CMEK) already protects, even after you replace the key's policy. Start by gathering compartment IDs, covering former attachments as well as current ones. Put them all in the condition below and include the statement in the new policy:

```json
{
  "Sid": "AllowAnthropicCMEKDecryptExistingData",
  "Effect": "Allow",
  "Principal": {
    "AWS": "arn:aws:iam::915198916910:role/anthropic-cmek-client-us"
  },
  "Action": "kms:Decrypt",
  "Resource": "*",
  "Condition": {
    "StringEquals": {
      "kms:EncryptionContext:anthropic:compartment_uuid": ["<COMPARTMENT_UUID>"]
    }
  }
}
```

Its Sid is `AllowAnthropicCMEKDecryptExistingData`.